Client ID and client secret sit at different depths in the refresh configuration of an MCP OAuth credential for a Claude Managed Agents vault, the object holding MCP server credentials. In the Go SDK, the ID is set directly as `ClientID`, beside `TokenEndpoint`, `RefreshToken` and a `Scope` such as `anthropic.String("channels:read chat:write")`. The secret is nested two levels further down:

```go
TokenEndpointAuth: anthropic.BetaManagedAgentsMCPOAuthRefreshParamsTokenEndpointAuthUnion{
    OfClientSecretPost: &anthropic.BetaManagedAgentsTokenEndpointAuthPostParam{
        ClientSecret: "abc123...",
    },
},
```

All five fields belong to the struct assigned to the credential's `Refresh` field, whose type is `anthropic.BetaManagedAgentsMCPOAuthRefreshParams`.